Someone at a car-wash chain edited the settings file of its booking assistant on Friday afternoon. Since then, each customer message sent to Claude in Microsoft Foundry comes back with `Invalid model parameter`, and the on-call developer does not know which line was touched.

This error points at the `model` parameter, which is spelled `Model` in the C# and Go SDKs. On Foundry it must contain the deployment name, meaning the name given to the model when it was deployed. By default that is the model ID, such as `claude-opus-5-5` for Claude Opus 5.5, but a deployment can have a custom name.

The fix has two parts. The developer opens the Foundry portal and checks that the deployment exists and is configured correctly. The developer also sets `model` in the assistant's settings to that deployment's name, then sends a test message.